Comparing a company's pay bands against real-time market data, and pulling verified market benchmarks by role, level and location, both depend on one condition: a compensation data connector has to be connected. In Anthropic's HR plugin, the `/comp-analysis` skill marks this connector with the placeholder `~~compensation data` and directs Claude to take those two steps when it is present.